**Q: I've used agent APIs before and care about ordering. In what sequence does launch-your-agent create things for the first run, and how do I watch it?**

Anthropic's launch-your-agent skill for Claude Code launches v0, the first version of your agent on Claude Managed Agents, in a fixed order: the environment, then the agent, then the session, then the outcome kickoff. The kickoff is the event that starts the work, and it runs on eval case 1, the first of the test cases collected in the interview. Claude then watches the stream and hands you the Console link for the workspace that your API key belongs to.